**Incident review: a failed EFS storage setup deployed from a reading copy**

*An illustrative review for platforms on Claude whose customers hold their own Amazon S3 bucket under Enterprise Frontier Safeguards (EFS).*

**What happened.** A customer's infrastructure team asked to see the AWS roles before onboarding. The platform's account manager pointed them to the seven-role CloudFormation template printed in Anthropic's documentation. The team found deployment instructions in the file's header, followed them, and reported that the stack was ready. **Test setup** then failed.

**Cause.** The published CloudFormation template and its Terraform counterpart exist so that readers can review each role's full policy. Where Anthropic's AWS organization ID belongs, they contain the stand-in `o-xxxxxxxxxx`, and a setup made from them does not pass **Test setup**.

**Contributing factor.** Both published files have headers that explain how to deploy. Those headers do not change the rule: the copies are not to be deployed.

**A fix that was rejected.** One engineer proposed writing the roles by hand and pasting in trust policies from the published Terraform file. Copying a trust policy from either reading copy is ruled out just as deploying one is.

**Resolution.** The customer ran the file from the Create in AWS step of the **Connect storage** dialog box, which is the only file a customer should run. The commands in that step already carry the platform's organization ID and the customer's user profile ID.

**Follow-up actions.**
- Onboarding emails now label the published template and Terraform file "for review only."
- The file and commands to run are taken solely from the Create in AWS step.